**Briefing: how the written-consent skill uses house precedent**

*Subject.* The `written-consent` skill in the corporate-legal plugin of Anthropic's claude-for-legal repository drafts unanimous written consents, the instruments by which a board or committee approves actions without a meeting. It builds each draft in the company's house format, using a prior consent as the base.

*Rationale.* The skill holds that a consent written without the house format needs more correcting than it saves. Its argument is that resolution language, recital depth, authorisation boilerplate and signature-block conventions are all house-specific, so a reviewer would rewrite a generic draft from scratch. It describes precedent-free drafts as the highest-rework-to-value output it can produce, which is how it justifies its hard stop when neither a repository nor a seed consent is available.

*Configuration.* The repository's location is recorded under `## Board & Secretary` in `~/.claude/plugins/config/claude-for-legal/corporate-legal/CLAUDE.md`. From the same section the skill loads the house resolution language, the scope of written consents and any limits, the state of incorporation and the board composition. The state of incorporation drives notice requirements, and the board composition supplies the signatory list.

*Search.* With a repository connected, Step 2 directs Claude to search by action-type keyword, such as "officer appointment", "equity grant" or "bank authorization". The most recent matching consent is returned, unless multiple close matches turn up. In that case Claude lists them by title and date and asks which is closest, or whether to use the most recent.

*Use of the precedent.* Claude is then to read the selected consent and extract four things: resolution language, recital structure, authorization language, and any specific conditions or carve-outs. Differences between the prior action and the current one are noted for updating in the new draft.